# Checklist: keys, validation and errors in a Ruby MCP client

Use this checklist on a Ruby client built from the Model Context Protocol (MCP) "Build an MCP client" tutorial, which connects Claude to the tools of an MCP server.

**Credentials**

- API keys are stored securely in a `.env` file, which the tutorial client loads with `dotenv`.
- The `ANTHROPIC_API_KEY` in that file is valid. If the client reports `Anthropic::Errors::AuthenticationError`, this entry is the thing to check.
- Each tool's required environment variables are set. The message `Tool execution failed` calls for verifying them.

**Input from the server**

- Server responses are validated.
- Tool permissions are treated with caution.
- Any check on tool names follows the format that MCP specifies. A client can validate names against that format, and a name that conforms to it should not fail the client's validation.

**Failures**

- Tool calls are wrapped in `begin`...`rescue` blocks.
- Error messages are meaningful to the person reading them.
- Connection issues are handled gracefully.

The tutorial's chat loop applies the same `begin`...`rescue` construct around each query, printing the error message and returning to the prompt:

```ruby
begin
  response = process_query(query)
  puts "\n#{response}"
rescue => e
  puts "\nError: #{e.message}"
end
```

Here `process_query` is the client method that sends a query to Claude and runs the tools Claude requests.